An instructional coach sends Claude a link to a weather lesson on a publisher's website. The page already lists a standard, so he assumes the work of checking standards is finished once the page loads. The `k12-lesson-differentiation` skill, one of the agent skills in Anthropic's anthropics/k12-teacher-skills repository, treats the two jobs as separate.

Its science reference states that fetching a lesson by URL "completes Step 1 only" and does not replace standards grounding. After the fetch, Claude is told to continue to Step 2, named "Ground in standards". The reference rates the omission as serious: skipping Step 2 after a URL fetch is the same critical failure as skipping it for an uploaded lesson. The coach's linked lesson is therefore held to the same grounding requirement as a file he might have attached.